At a genealogy site, a family-history assistant spends hours on one ancestor, reasoning at length and pulling up record after record. Its context fills with reasoning from earlier turns and with lookups that nobody needs anymore, and the developer has been writing two separate cleanup scripts.

Context editing, a beta Claude API feature enabled with the `context-management-2025-06-27` header, handles both in one request. Thinking block clearing (`clear_thinking_20251015`) removes thinking blocks from earlier turns, and tool result clearing (`clear_tool_uses_20250919`) removes old tool results. Both go in the `context_management.edits` array, and order matters: whenever more than one strategy is used, `clear_thinking_20251015` must come first.

```python
context_management={
    "edits": [
        {"type": "clear_thinking_20251015", "keep": {"type": "thinking_turns", "value": 2}},
        {"type": "clear_tool_uses_20250919"},
    ]
}
```

The API makes these edits before the prompt reaches Claude, so the application keeps its full history.